On two cloud platforms you can start sending user profile IDs, which attribute requests to end customers, with nothing linked beforehand. They are Claude Platform on AWS and Claude Models on Google Cloud (Anthropic managed). This holds when the profiles come from your own organization on that same platform. Amazon Bedrock and Claude Models on Google Cloud (Google managed) differ, because there you first link each AWS account or Google Cloud project that sends IDs.